**Deciding which call still needs work**

Only one of the two calls below is waiting on the application. The catalog search finished on Anthropic's servers before the Claude API response arrived, so replying to it with a `tool_result` is never correct. The weather lookup has not run yet: the application executes it and returns a `tool_result`, as with any ordinary tool. With tool search on Claude 4.5 and later models, the completed search has type `server_tool_use` and the pending call has type `tool_use`.

```json
[
  {
    "type": "server_tool_use",
    "id": "srvtoolu_01ABC123",
    "name": "tool_search_tool_regex",
    "input": { "pattern": "weather", "limit": 10 }
  },
  {
    "type": "tool_use",
    "id": "toolu_01XYZ789",
    "name": "get_weather",
    "input": { "location": "San Francisco", "unit": "fahrenheit" }
  }
]
```